**Q: What exactly is the `md5` value in Compliance API file metadata a hash of, and why is it sometimes null?**

In the response of the Claude Compliance API's Get file metadata endpoint (`GET /v1/compliance/apps/chats/files/{claude_file_id}`), `md5` is the MD5 hash of the file's preferred downloadable variant, as recorded at upload time. It is written in lowercase hex:

```json
"md5": "5d41402abc4b2a76b9719d911017c592"
```

The field is null when no stored hash is available for the file. Since the value was recorded at upload, it can disagree with the `Content-MD5` header that the sibling `/content` endpoint sets on a download. That header is base64 per RFC 1864 and is computed over the exact bytes served, and it is the authoritative one when the two differ.